Usage must satisfy every separate filter in a request to the beta Usage and Cost Analytics API on Claude Platform, but any one value inside a filter is enough to satisfy it. So a workspace filter plus an API key filter returns only that key's traffic in that workspace (AND), whereas two model values return traffic for either model (OR). No `group_by[]` is required. Most dimensions that can be grouped offer such a list filter, capped at 100 values and repeated in bracket notation, as in `models[]=claude-opus-5-6`.